**Q: If a premature message reaches the dispatcher but gets thrown out before anything reads its body, that's fine under Claude Security's reachability audit, isn't it?**

Yes. The early reachability audit, stage 2 of the attack-surface-analysis skill in the Claude Security plugin for Claude Code, separates processing from rejection. A message rejected at dispatch before its body is touched is correctly gated. For a state-ordering finding, handler or parser code must actually execute earlier than the protocol's required ordering permits. The distinction matters most when a guard exists but runs late: if the body is parsed, decompressed, or verified first and the message is rejected afterwards, parser code has already run early, and the audit records that as a "parse before state check" finding.